**My Console Admin API key can do everything in the Claude Admin API, so I can create service accounts with it too, right?**

No. The service-account, federation-issuer, and federation-rule endpoints take one credential only: an access token with the `org:admin` scope, sent in the `authorization: Bearer` header. These endpoints manage the Workload Identity Federation resources, meaning non-human identities, OIDC identity providers, and the rules that connect them.

A Console Admin API key (`sk-ant-admin...`) isn't accepted on those endpoints. Neither is a personal key or a service account key, even one scoped to the organization, although the Admin API accepts those credentials elsewhere. To obtain an `org:admin` access token as a user in a Claude Console organization, you need the admin role.